A ticket-resale watchdog app blocks `amazon.com` in Claude's web searches, or so the config file appears to say. Results from that site still come through. The entry was copied from a forum post, and its first letter turns out to be a Cyrillic `а`.

This is a homograph: `аmazon.com` with the Cyrillic character looks identical to `amazon.com` but is a different domain. Unicode characters in domain names can bypass the domain filters of Claude's web tools this way. Keep `allowed_domains` and `blocked_domains` to ASCII-only names, and audit the entries already in place. Plain Python can flag suspects before the list goes to the Claude API:

```python
blocked_domains = ["аmazon.com", "example.com"]
suspects = [d for d in blocked_domains if not d.isascii()]
print(suspects)  # the Cyrillic spelling is flagged
```

Retype each flagged entry in ASCII characters, in allow lists as well as block lists.